**Q: I'm guessing "Claude Code: Advanced" is mostly slides and demos, with nothing I can actually take back to my project. Am I right?**

No. According to Anthropic, participants in the "Claude Code: Advanced" workshop work in a real codebase for the entire 90 minutes, and the session is described as hands-on. Anthropic also says attendees leave with configurations they can commit to their own repositories that same afternoon. The topics taught in that codebase include CLAUDE.md memory, skills, MCP servers, permission modes, hooks and agent orchestration, with Anthropic's Claude Code specialists leading the session.